Capacity, code compliance, the condition of concealed components, whatever lies behind or above something, and dimensions with no reference object in view: a job-site photo settles none of these. What it can settle is make and model from an equipment nameplate, visible condition and age, what is already installed, approximate layout, obvious obstructions and access constraints. Being honest about this split is what keeps a business owner out of trouble, according to the discovery extraction reference that Anthropic's Small Business plugin includes with its proposal-builder skill.